EDEN is, in Basecamp Research's description, the company's frontier biological foundation model. It is trained on BaseData, which Basecamp Research calls the world's largest biological dataset. By the company's figures, BaseData holds over 10 billion novel genes from more than a million species, collected across 200+ sampling expeditions in 30+ countries. Claude can reach EDEN through the EDEN by Basecamp Research connector in the Claude marketplace, which is for research use only.